# Forum answer: turning tools off for the last turn of a PHP chat app

> My app talks to the Claude Messages API through the PHP SDK. It sends three tools on each request and uses prompt caching. For the closing summary I want text only. If I just leave the tool choice unset, will Claude skip the tools?

Leaving it unset won't guarantee that. The default depends on whether the request provides tools. With tools present, the unset parameter means `auto`, so Claude may call one or may answer directly. The default is `none` only for requests that contain no tools at all.

To block calls explicitly, set the option to `none`, the value under which Claude can't call tools. The remaining values won't do it: `auto` makes a call optional, `any` demands a call to some tool, and `tool` demands a call to the tool you name. Claude Fable 5.2 and 5.1, Claude Mythos 5.2 and 5.1, Claude Opus 5.6 and 5.5, and Claude Sonnet 5.6 and 5.5 reject those last two with a 400 error.

Watch the spelling when you search for it. The parameter is called `tool_choice`, but PHP and Java expose it as `toolChoice`. A colleague working in Go or C# will see `ToolChoice`.

Your cache is the other thing to think about. Prompt caching keeps parts of a prompt cached between requests, and a `tool_choice` that differs from the previous request invalidates the cached messages. Going from `auto` during the chat to `none` for the summary is such a change. The tool definitions and the system prompt remain cached, so the loss is limited to the message history.